**SSH error messages in Claude Desktop: the first step**

The message that Claude Desktop shows when an SSH session fails to connect or stops is the starting point for the fix. If it contains instructions, follow them first. When it has none, or when it comes back after you followed them, look up what it means. Search the Desktop SSH troubleshooting page for either the error's title or the short reason printed after `Connection failed:`. If the message names a host, replace that name with `<host>` in the search.